A trade journalist on deadline is writing about who does what when an AI company, a firm that builds for advisors and the advisor all share one workflow. She needs a short way to explain the roles.

Dynasty offered one on Anthropic's Claude for Financial Advisors page: "Anthropic is the engine, Dynasty is the plane, and the advisor is always the pilot." In Dynasty's telling, it builds the plane so that advisors can fly it at scale and safely, without ever touching the machinery underneath.

The metaphor assigns three jobs. Anthropic supplies the power, Dynasty builds what advisors operate, and the advisor steers. Dynasty said the result is that it is giving advisors their time back rather than another dashboard, and it called this "the moment the industry stops adapting to AI and starts running on it."